Testers of a wedding-planning dashboard report something odd: the attachments screen lists mood boards from every planner in the company. The dashboard's backend calls a self-hosted Claude Managed Agents server and authenticates each request with the server API key.

This is how the Files API behaves on a self-hosted server, where it is in preview and needs the `self-hosted-files-2026-12-09` beta. Access to files depends on the role, and two kinds of caller reach every file: administrators and the server API key. A file listing made with that key therefore isn't limited to one planner.

The key suits jobs that need all files. For a per-person view, the `developer` and `user` roles are narrower: they reach only the person's own uploads and the files of sessions that the person can read. An upload can be listed or deleted, but clients can't download it.